**A long conversation that drifts between date folders**

A telecom operator files Claude Code conversations into folders named by start date. A long-running conversation appears in one folder on Monday and again in a later folder on Friday, and eventually stops arriving.

The dates come from local sessions in the Compliance API, which lists conversations run on users' machines for Claude Enterprise organizations. `created_at` is not a fixed start time. It is the UTC timestamp of the earliest Claude API call still retained, and `updated_at` is the UTC timestamp of the last call. As the oldest calls pass the retention period, `created_at` moves forward. When every call has aged out, the session is no longer returned.

Since `created_at` can differ from one run to the next, a job that re-walks the list should deduplicate on the session's `id` and name its files after that.